**Q: What does the close-management skill in Anthropic's finance plugin do?**

It manages the month-end close process with task sequencing, dependencies and status tracking. The skill is part of the finance plugin in Anthropic's knowledge-work-plugins repository on GitHub, at `finance/skills/close-management/SKILL.md`. It is meant for four situations: planning the close calendar, tracking close progress, identifying blockers, and sequencing close activities by day. The frontmatter, the metadata block at the top of the file, sets `user-invocable` to `false`:

```
---
name: close-management
description: Manage the month-end close process with task sequencing, dependencies, and status tracking. Use when planning the close calendar, tracking close progress, identifying blockers, or sequencing close activities by day.
user-invocable: false
---
```